Opening every subagent's stream is unnecessary if the goal is to catch requests that wait on your client in a Claude Managed Agents (beta) multiagent session. A tool call may need approval, either because its policy is `always_ask` or because it is `auto` and the server reached no determination. A custom tool call needs its result from you. Both kinds of event are cross-posted, with `session_thread_id` naming the originating session thread, to `/v1/sessions/{session_id}/events/stream`. That session-level stream is called the primary thread.